The secretary of a neighborhood running club has been asked to bring an activity to the end-of-season dinner. He knows he wants the members playing something together, perhaps a party game, but he has no theme or concept yet and wonders whether a tool for designing games is any use before an idea exists.

His case is covered by board-game-design, the skill included in the Board Game Design plugin in the Claude marketplace. The skill's description says to use it when someone wants to make, create or design a game to play together, and it names board games, card games and party games. The audiences it lists are family, friends, a couple or a club, along with a game made as a present. The description also covers someone who asks for a game idea, so asking for one is a valid starting point for the secretary.